A cousin who studied in Madrid once turned a leatherworker's Etsy wallet listing into Spanish as a favor. The leatherworker reads no Spanish and now wonders whether the measurements survived and whether the text sounds natural to a native speaker.

Checking work like this is the job of `review-translation`, a skill in the Translate Listings for Etsy plugin on the Claude marketplace. It examines an existing translation of an Etsy listing for four kinds of problem: lost facts, tags over 20 characters, wrong words and unnatural phrases. A lost fact, in his case, would be a wallet dimension that appears in the English text and is missing from the Spanish one. According to the skill's description, it is meant for cases such as a seller pasting a translation or asking if it is good, so the leatherworker can paste the Spanish text and ask exactly that.